**I asked the Claude Enterprise Admin API for 20 permissions on a custom role and got fewer back. A short page means I've reached the end, right?**

Not on this endpoint. `GET /v1/organizations/rbac_roles/{rbac_role_id}/permissions` leaves out rows for any feature that your organization doesn't have enabled. Because of that filtering, a page can hold fewer rows than the `limit` you requested while `has_more` is still `true`.

If your loop stops when the row count drops below `limit`, it can miss permissions and under-report what the role grants. Decide whether you're finished by checking `has_more`: keep paging while it is `true`, and stop once it is `false`. Also remember that the list won't show rows for features that aren't enabled for your organization.